**What the agent sees when memory goes wrong in a self-hosted sandbox**

A memory store in Claude Managed Agents (beta) is held by Anthropic. In a self-hosted sandbox, the `EnvironmentWorker` places a copy under `/mnt/memory/` and reconciles it with the store periodically. Very little of that process is visible to the agent as an error.

The one visible case involves stores attached with `access: "read_only"`. The `write` and `edit` tools refuse any change below such a directory, and the refusal comes back as a tool error. No other memory error reaches the agent. Behind the tools, the worker uploads nothing for that store, and the memory-store endpoints themselves reject writes authenticated with the session's `secret`.

The `bash` tool is not stopped locally. A shell command can alter a file in a read-only store's directory, but the alteration is never synced, and the next remote change overwrites it.

Conflicts on writable stores are silent too. Consider an agent that edits `notes.md` after another session has changed the same file in the store since the last sync. The `edit` call succeeds. At the next sync the store wins: the worker retains the remote version, replaces the local file and logs a warning. The agent can read the file again and repeat its change.

A configuration choice produces a third invisible case. A sync interval of `None` (Python `memory_sync_interval`), `null` (TypeScript `memorySyncIntervalMs`) or a negative duration (Go `MemorySyncInterval`) turns memory support off. The system prompt still describes attached stores, yet none is downloaded or synced, so that setting belongs only on workers whose sessions never attach stores.